**Should I copy my `networking` settings to a self-hosted Managed Agents environment?**

My cloud environment uses `limited` networking with an `allowed_hosts` list. I'm moving to `type: "self_hosted"` and planned to bring the block along so outbound traffic stays restricted. Will everything else carry over as well?

**Answer:** That block won't restrict anything there. In Claude Managed Agents (beta), `networking` does not apply to a `self_hosted` environment, where `bash`, file operations and code execute in a container you control. Egress, meaning outbound network traffic from that container, is yours to manage in your own infrastructure.

Review your session resources too before migrating. Mounting resources of type `file` and `github_repository` behaves differently in a self-hosted sandbox than in a cloud environment, and so do memory stores, which provide persistent cross-session memory. Don't assume that the cloud behavior holds for any of the three.